**True or false: five claims about fallback credit availability**

Fallback credit lets a refused Messages API request be retried on another Claude model without paying to cache the conversation twice. The refusal returns a token, and the retry sends it back.

**1. Fallback credit is part of the standard API, so no opt-in is needed.**
False. It is in beta. A hand-written retry needs a beta header, the mechanism that opens experimental features and new model capabilities ahead of their arrival in the standard API.

**2. One header value can serve every supported platform.**
True. `fallback-credit-2026-07-01` is valid on Amazon Bedrock, Amazon Bedrock (bedrock-runtime), Claude Platform on AWS, Microsoft Foundry, the Claude API, and Claude Models on Google Cloud in both its Anthropic managed and Google managed forms.

**3. Since Claude Sonnet 5.6 is listed on Microsoft Foundry (hosted on Azure), Claude Opus 5.6 is too.**
False. For fallback credit, the Azure-hosted Sonnet entries are Claude Sonnet 5.6 and Claude Sonnet 5.5, but the Opus entries are Claude Opus 5.5 and Claude Opus 5. Claude Opus 5.6 is absent.

**4. Both Microsoft Foundry offerings cover the same models.**
False. Microsoft Foundry (hosted on Anthropic) shares the Claude API's ten-model list, which includes Claude Fable 5.2, 5.1 and 5, Claude Mythos 5.2 and 5.1, and Claude Opus 5.6. The Azure-hosted list leaves out all six of those.

**5. A valid header settles whether fallback credit is available.**
False. The header and the model list are separate conditions. `fallback-credit-2026-07-01` is a correct header on Microsoft Foundry (hosted on Azure), yet Claude Fable 5.2 is still not listed for fallback credit there. Batch processing is another limit, because it neither returns nor redeems tokens.